**Oracle and null baseline controls**

The oracle and the null baseline are two control runs sent through an eval's whole pipeline before its first full pass. The oracle is the known-good input: the reference answers, or a variant that should score near 100%. The null baseline is the known-bad input: empty output, a constant answer, or the majority class. For an eval built on the Claude API, the two runs take minutes and catch most wiring bugs before those bugs cost a full pass.